When the goal is to let Claude operate web pages or test a web application end to end, the Claude marketplace offers a Microsoft MCP server for the job. The server gives Claude the ability to click page elements, complete forms, capture screenshots and carry out automated browser testing workflows. This plugin is called Playwright, and its listing appears at claude.com/marketplace/plugins/playwright.